A 403 comes back when the agent in the claude-quickstarts OpenShell demo runs this command:

```sh
curl -sS https://api.anthropic.com/v1/models
```

The route list refuses it, since `/v1/models` is not among the six allowed routes. The connection itself is permitted: the agent's shell is started by the Claude Managed Agents worker, `/usr/local/bin/ant`, so it can use all six of the worker's routes. Worker and agent are not kept apart, because NVIDIA OpenShell checks the connecting program or any of its parent processes against the policy's `binaries` list.